**Q: Our coding agent has a user watching a spinner. Apart from the bill, what does an advisor setup cost in waiting time?**

The added wait is the consultations. In an advisor pairing, the executor (the model doing the task) asks a second model, the advisor, for guidance. In Anthropic's internal agentic-coding benchmark of 370 repository tasks, where Claude Fable 5.1 was the advisor, that came to about one or two extra frontier-model calls per task.

Each of those calls sat on the task's critical path, so its duration counted toward the time your user would spend waiting. The Claude Opus 5.5 executor received 1.35 consultations per attempt, and the August 2026 pairing with a Claude Opus 5 executor averaged about two. Plan for one or two more frontier-model calls in your latency estimate.